**Q: My foreman writes hourly rates next to each name on the paper timesheet. Will Claude's payroll-prep skill use those?**

It won't. The payroll-prep skill in Anthropic's Small Business plugin takes pay rates from the payroll record and never from the timesheet. When Gusto is connected, rates come from Gusto, and when QuickBooks Payroll is connected, they come from the QuickBooks payroll record. The skill's timesheet intake reference explains the rule this way: "A rate written on a paper timesheet is a note, not a record." Your foreman's figures therefore don't set anyone's pay in the run.